Five tool names begin with `protein_` (`protein_hash`, `protein_get`, `protein_pfam`, `protein_dnds`, `protein_loci`), two with `contig_` (`contig_get`, `contig_samples`), two with `gtdbvr_` (`gtdbvr_get`, `gtdbvr_by_genome`) and two with `seq_search` (`seq_search`, `seq_search_status`). Alongside them are `search_fast`, `expand_clusters`, `sample_get` and `expand_uniref50`. All of these belong to mgdb, the metagenomic database plugin that gives Claude read-only access to proteins from public sequence archives.